**`agentJoined` and `agentLeft` in the Zoom Cobrowse SDK**

`agentJoined` and `agentLeft` are Zoom Cobrowse SDK events that each pass an agent object to their callback. For `agentJoined`, the Cobrowse SDK API reference in the partner-built Zoom plugin (Anthropic's `knowledge-work-plugins` repository) lists `agent.name`, the agent's display name, and `agent.userId`, the agent's user ID. `agentLeft` passes its agent object when the agent has disconnected.

```javascript
cobrowse.on('agentJoined', (agent) => {
  // agent.name - Agent display name
  // agent.userId - Agent user ID
});

cobrowse.on('agentLeft', (agent) => {
  // Agent disconnected
});
```